Sometimes a Claude Messages API request is attributed to a user profile, and the organization linked to that profile has a problem on its own account that stops Anthropic from billing it at the moment. The call to `POST /v1/messages` then fails with HTTP status 402. No reason is disclosed to the caller. The body identifies the condition only by its code: `error.details.error_code` holds `linked_organization_billing_unavailable`.